An author of an Anthropic Cookbook can write as "you" (second person) or as "we" (first person plural), but the choice has to hold throughout a single notebook. The writing should teach and build the reader's agency, sound professional while remaining approachable, and respect how intelligent and how short of time the reader is. These expectations form the Voice & Tone guidelines of the cookbook-audit skill in anthropics/claude-cookbooks.